Staff rotate often at a university admissions office, and its operations manager wants an internal tool that controls who can open each shared message box, whether by individual person or by call queue.

In Zoom Contact Center these are inbox access users and inbox access queues. The Zoom plugin for Claude, in `anthropics/knowledge-work-plugins`, has a granular scopes reference that gives the OAuth scope (the permission string an app requests) for each call.

For users, `contact_center:read:inbox_user:admin` gets an inbox's users, `contact_center:write:inbox_user:admin` assigns them and `contact_center:delete:inbox_user:admin` unassigns them.

For queues, `contact_center:read:list_inbox_queues:admin` gets the access queues, `contact_center:write:inbox_queue:admin` assigns them and `contact_center:delete:inbox_queue:admin` removes them.

The queue read scope breaks the symmetry: its resource is `list_inbox_queues`, while assigning and removing use `inbox_queue`. Her tool needs all six scopes to handle both kinds of access.